Enterprise Admin API keys don't expire. These keys belong to Claude Enterprise organizations, which are managed at `claude.ai`, and programs use them to call the Admin API and the Compliance API within the limits of the key's scopes. Because no expiry date retires the key, changing it is a task that you start yourself: create a new key, switch your program to it and check that its calls succeed, then delete the old key on the API settings page in claude.ai.